# Diagnosis: A Claude Fable 5 Pilot That Shows Little Gain

**Symptom.** You pointed an existing application at Claude Fable 5, reran your usual tasks, and the output looks no better than before, or slightly worse.

Two parts of the pilot's setup are worth checking before you draw a conclusion about the model.

## Cause 1: the tasks were too easy

Testing Claude Fable 5 only on simpler workloads tends to undersell its capability range. The recommended starting point is the top of your difficulty range: a task harder than what you would assign to prior models.

**Fix.** Choose such a task and run it in three stages. Have Claude Fable 5 scope the work, let it ask clarifying questions, and then have it carry the task out.

```text
We need to replace our job scheduler without downtime. Scope this project,
ask me whatever you need clarified, then carry it out.
```

## Cause 2: old skills are constraining the model

Skills are packaged instructions that an agent follows for a type of work. Those written for earlier models are often more prescriptive than Claude Fable 5 needs, and the excess can lower the quality of what it produces.

**Fix.** Review the prompts and skills that the pilot inherited. Compare results with an older instruction present and absent, and consider removing it where Claude Fable 5 does better by default. The comparison matters, because the case for removal rests on default performance being better.

You do not have to do all the rewriting by hand. Claude Fable 5 does a good job of updating skills as it works, drawing on what it learns from the current task, so the harder pilot task is also an occasion to let it revise them.